A bridge reconciliation table is the companion that the variance-analysis skill in Anthropic's finance plugin (knowledge-work-plugins repository) pairs with a waterfall chart, the chart that walks from a starting value to an ending value through drivers. The table has columns for Driver, Amount, % of Variance and Cumulative, with one row per driver and a closing Total variance row at 100%. The skill notes that the percentage for an individual driver can exceed 100% when there are offsetting items.